Two notes sit on Farid's desk about the room finder he built for a coworking space with the MCP Python SDK: it doesn't check equipment, and its hour runs on a 24-hour clock. He knows Claude needs both facts but isn't sure where each goes.

A fact about the tool as a whole belongs in the docstring, the triple-quoted text that becomes the description Claude reads. A fact about one input belongs in that input's type hint.

```python
from typing import Annotated
from pydantic import Field

@mcp.tool()
async def find_available_rooms(
    day: date,
    hour: Annotated[
        int, Field(description="Start hour on a 24-hour clock (2 p.m. is 14).")
    ],
    people: int = 1,
) -> dict[str, Any]:
    """Find rooms that are available for one hour and seat enough people.

    It returns each room's ID, name, and seat count but no equipment details.
    """
    ...
```

The equipment limit went into the docstring, and the clock went into the hint for `hour`.